# Sampling settings on Claude Platform in the first half of 2025

Two request parameters shape how a Claude model picks its next token. Temperature controls how much randomness enters the choice, and `top_p` controls nucleus sampling, which limits the choice to the most probable tokens up to a cumulative probability. A default tied to each parameter changed in 2025, one in the Claude Console and one in the Messages API.

The Console change came on February 24, 2025. New prompts had started at temperature 0, and from that date they started at 1, the same default that the API used. Prompts that were already saved kept their settings.

The API change came on May 22, 2025, when the default `top_p` dropped from 0.999 to 0.99 for all models. The stated goals were better answer quality and fewer tool errors. A request could restore the earlier behavior with an explicit field:

```json
"top_p": 0.999
```

The same release set a range for requests that used extended thinking: `top_p` could take values between 0.95 and 1 when thinking was enabled.

Extended thinking is a model's step-by-step reasoning. Claude Sonnet 3.7, launched on February 24, 2025, offered two modes in one model: a near-instant response, or thinking shown step by step. Claude Opus 4 and Claude Sonnet 4 followed on May 22, 2025, also with extended thinking capabilities. For these Claude 4 models, the default output was a summary of the thinking process. The full thinking came back encrypted in the `signature` field of the `thinking` block.